**"As sent" versus "as processed" on models that strip thinking**

"As sent" is the conversation in your request, and "as processed" is the version that the Claude API acts on. They differ by default on Claude Haiku 4.5 and, on platforms that still serve them, on Claude Sonnet 4.5, Claude Opus 4.1, Claude Opus 4 and Claude Sonnet 4. After a user message that isn't a tool result, the processed version omits the thinking blocks (Claude's reasoning) found in earlier assistant messages. The API handles the request as though those blocks had never been included, so you don't need to delete them yourself.